**Every 30 seconds: possible with a deployment schedule?**

*Also, I want another job on Friday evenings New York time. Do I convert to UTC myself? This is Claude Managed Agents.*

Thirty seconds is too fine, because minute-level granularity is the maximum for a scheduled deployment (beta, header `managed-agents-2026-04-01`). For the Friday job, no conversion is needed. The `schedule` object has `"type": "cron"`, a cron `expression` and an IANA `timezone`, so you write the local time and name the zone:

```json
"schedule": {
  "type": "cron",
  "expression": "0 20 * * 5",
  "timezone": "America/New_York"
}
```

That expression means 8:00 PM on Fridays in New York. Around daylight saving changes, nonexistent local times are skipped and repeated ones fire twice, so avoid the 1-3AM local window or use UTC where that matters.